# Feedback after a failed `@Claude !restart` in Claude Tag

Feedback sent from a Slack thread is the next step in Claude Tag when `@Claude !restart` doesn't cure a stall. The `!restart` command archives a stuck session and starts a fresh one that rereads the thread. If the same request stalls again on that fresh session, send feedback from that thread so Anthropic can investigate.